**Q: How do I tell why Claude Desktop shows "Claude's SSH sign-in helper isn't working on this computer"? One user read me the words "it is missing". We have Macs, Linux machines and Windows PCs.**

Select **View details** on the card and read the `What failed:` line, which states the cause. The helper is the program that shows the OpenSSH client's prompts during an SSH remote session sign-in.

When that line says `it is missing`, the remedy depends on the platform:

* **macOS or Linux**: reinstall Claude Desktop.
* **Windows**: update Claude Desktop. Don't uninstall or reset the MSIX package, even if the card suggests reinstalling, because that can delete data kept in the package.

So find out which operating system the user has before you give any instructions.